A seasonal tour guide plans to cancel his Claude subscription for the winter and come back in spring. He has an unused free usage refill and assumes that it will be waiting for him.

That assumption is risky. The refill is a limit reset, an offer given occasionally to eligible Claude plans. Once a cancellation or downgrade takes effect, any unused reset is no longer available on the Free plan or the lower plan. Even if he returns to the same plan or a higher one before the reset expires, there is no guarantee that he gets it back. After resubscribing he should check Settings > Usage, and if the reset is listed there, he can use it. He can also use it before the cancellation takes effect, since hitting a limit first isn't required.